A founder added an AI teammate to two Slack channels last quarter. Both are going well, and he has run out of ideas for a third. He also wonders whether saved time is the only thing worth watching for.

Anthropic's Claude Tag guide for startups (November 13, 2026), which draws on conversations with eight startups, speaks to both. Claude Tag is Claude working in Slack channels. For teams unsure where to go next, the guide suggests tagging Claude and asking what it has learned about the org and which use cases it would expand to.

On the second question, authors Michael Segner and Jacqueline Wibowo concluded that the startups' "wow moments weren’t always about speed." Often Claude found something no one had asked it to look for. Sometimes the surprise was its restraint, and sometimes it was the unexpected exchanges.